When most deals in a period do not disclose a pre-money valuation, the Avg Pre-Money Valuation card on the deal digest slide is swapped for another metric, such as Median Round Size or # New Unicorns. Otherwise it stays in place alongside Total Raised, # Rounds and Largest Round, which completes the set of four headline numbers. That row of stat cards, including the substitution rule, is defined by funding-digest, the S&P Global plugin skill that turns Capital IQ funding data into a single PowerPoint slide.